**`/v1/organizations/apps/project_tag_keys`**

In the Claude API's beta Organization endpoints, a `GET` on this path lists the organization's project tag keys, the keys used in projects' tags, with the newest first. Adding a `{project_tag_key_id}` to the path retrieves a single tag key, and that lookup works whether or not the key is archived.

```
GET /v1/organizations/apps/project_tag_keys
GET /v1/organizations/apps/project_tag_keys/{project_tag_key_id}
```